**Design note: where to put customization in Claude**

A team adopting Claude on an Enterprise plan soon has preferences, background details and procedures that it wants Claude to apply without retyping them. Claude has separate features for these, and this note sorts them by what each one holds.

**Personal preferences belong in personalization.** Claude's personalization features include a preferred name, language settings, memory and custom styles. A custom style is a response style that a user creates and applies, for example concise, detailed, formal or casual. A person who wants shorter answers needs a style.

**Continuity belongs to memory and chat search.** Memory lets Claude retain key details across sessions. Chat search serves the related need of locating a past conversation, such as the one in which a product name was chosen.

**Procedures and expertise belong in Skills.** A Skill is a reusable set of instructions that teaches Claude a specialized workflow or knowledge of a domain. There are two ways to build a custom Skill: through natural conversation or through manual configuration. Organizations can provision Skills, deploying them across teams and managing an organizational skills catalog.

The decision for this team follows from that division. The steps for drafting the weekly status report become a Skill, since they form a workflow that many people repeat and that can be deployed to every team involved. Tone remains a personal matter, so one member applies a formal style while another prefers a casual one.